**Trying a different prompt, model or tool list for a single session**

A developer might want one Claude Managed Agents session to run with another system prompt than the one its agent carries. In the Ruby SDK, `model`, `system_` and `tools` are properties of the agent object, so a session that simply names the agent gets the agent's values. A session can replace them for its own run, without the change reaching other sessions, by passing its `agent` parameter in the `agent_with_overrides` form.